Structured output formats, meaning JSON, CSV and TSV, are preferred over free-form text for scripts in Agent Skills. Both the agent and standard tools (`jq`, `cut`, `awk`) can consume them, which makes the script composable in pipelines. Delimited data has unambiguous field boundaries, whereas a whitespace-aligned table is hard to parse programmatically.

```
# Whitespace-aligned — hard to parse programmatically
NAME          STATUS    CREATED
my-service    running   2025-01-15

# Delimited — unambiguous field boundaries
{"name": "my-service", "status": "running", "created": "2025-01-15"}
```